`PositionalTab` is the docx-js feature that Anthropic's docx skill prescribes for dot leaders and for right-aligned text on the same line as other text. It goes inside a `TextRun` and replaces literal `.` characters or padding with spaces. The skill names these two settings:

```js
alignment: PositionalTabAlignment.RIGHT
leader: PositionalTabLeader.DOT
```

A related layout rule covers horizontal rules in docx-js (the `docx` npm library): a table should not be used as one, and a paragraph bottom border does the job instead.